Olumide inherited an MCP server for a bike-rental Claude connector. When a token lacks a permission, the server says so without naming which one:

```http
HTTP/1.1 403 Forbidden
WWW-Authenticate: Bearer error="insufficient_scope"
```

He expects Claude to treat this as a dead end and wants to know what riders will really be asked to approve.

Claude still recognizes the response as step-up authorization, the flow in which a signed-in user is asked to re-authorize, even though the `scope` parameter is omitted. It then runs its normal scope selection in a fixed order. The discovery-time `WWW-Authenticate` scope comes first. Next is `scopes_supported` in the protected resource metadata, the JSON document that describes the MCP endpoint. Last is `scopes_supported` in the authorization server metadata.

Olumide can check those three places in order to predict the request, or he can add a `scope` parameter that lists every scope the user still needs.